Voice mode, the spoken-conversation feature of the Claude apps, received an update that Anthropic announced on July 23, 2026. From that day, voice mode began running on three models: Claude Opus, Claude Sonnet and Claude Haiku. The same update let it reach the tools that a user had connected to Claude, such as Gmail and Slack, and added many more languages in which a user could talk with Claude.